A museum's audio-guide script writer, built on Claude, is being tuned on two machines. One has the full report tool and the other only the smaller one. The engineer wants the scores in a plain tab-separated file, and she has begun writing separate export code for each machine.

Neither export is needed. The claude-api skill's `/claude-api hillclimb` eval loop has two report builders, the full viewer `build-report.mjs` and the fallback `build-report-lite.mjs`, and both write `trajectory/scores.tsv`. They differ in the report itself: the full viewer has trend charts, transcript comparison and per-round diffs, while the lite builder gives a summary table and per-case rows. Whichever one she runs, with `node` or `bun` on `.claude/hillclimb/<flow>/`, the scores file is produced. She should build only after the round's eval runner has exited, since a build during the run reflects just the cases finished so far.